Turns that fail because an inference provider or model gateway won't accept `thinking.block_binding` or the `thinking-binding-controls-2026-08-01` beta call for a settings change on a self-hosted Claude Managed Agents server. Some refusals need no fix to keep the turn alive, since the server sends the call again minus the field and the beta, but when turns do fail, set `inference.thinking_binding` to `false`. The opposite change suits a model gateway that passes the field and the beta through: under the `gateway` provider the setting starts off, so set it to `true`.